**Worked example: a read-only status dashboard on Claude Models on Google Cloud (Anthropic managed)**

A team wants a dashboard that displays its deployments and their runs, the contents of its memory stores, and its dreams. The plan is to give the dashboard `roles/claude.viewer`, the predefined Google Cloud IAM role that holds the `get` and `list` permissions on workspace resources. The table tests each planned call against that role.

| Call | Permission | Viewer allowed? |
| --- | --- | --- |
| `GET /v1/deployment_runs` | `deployments.get` | Yes |
| `GET /v1/deployment_runs/{deployment_run_id}` | `deployments.get` | Yes |
| `GET /v1/deployments` | `deployments.list` | Yes |
| `GET /v1/memory_stores/{memory_store_id}/memories` | `memoryStores.get` | Yes |
| `GET /v1/memory_stores/{memory_store_id}/memory_versions` | `memoryStores.get` | Yes |
| `GET /v1/dreams` | `dreams.list` | Yes |
| `GET /v1/organizations/analytics/cost` | `costAnalytics.list` | No |

The first row can surprise people: listing runs is a `get` operation, sharing its permission with `GET /v1/deployments/{deployment_id}`. `deployments.list` lists deployments and does nothing else.

The memory rows show that `memoryStores.get` reaches past the store to its memories and their version history, so the dashboard can show both.

Dreams is a research preview feature, and access has to be requested. Viewer includes `dreams.get` and `dreams.list`. A cancel button would not work, because `dreams.cancel`, like `dreams.create` and `dreams.archive`, belongs to User and Admin.

A cost panel fails with HTTP 403. `costAnalytics.list` is among the permissions that, of the predefined roles, only `roles/claude.admin` includes. The same holds for `usageAnalytics.list`, which a usage panel would need for `GET /v1/organizations/usage_report/messages` or `GET /v1/organizations/analytics/usage`.